**One update or two? Enabling workflows on an agent with a tool called `ant__search_tickets`**

Do it in one. In Claude Managed Agents (beta), an agent that has a custom tool whose name starts with `ant__` accepts only an update that sends `tools` with no `ant__` name in it. An `agents.update()` that carries just the `multiagent` block doesn't qualify, because it sends no `tools`.

The update that turns dynamic workflows on should therefore also send `tools`, with the tool either renamed (to `search_tickets`, for example) or removed. If the agent has several tools with that prefix, handle all of them in that update. Until the name is gone, new sessions on the agent are refused with a 400, while existing sessions go on.